**Q: Asking Claude inside an artifact: it only counts against my limits once I send the request, right?**

No, it counts earlier than that. In the beta for asking Claude from inside an artifact, Anthropic's November 30, 2026 changelog entry states: "Requests use your plan's usage limits as soon as you start typing." After you select the Claude icon in the corner of an eligible artifact that you can edit, usage begins with your typing and does not wait for you to finish the request. The limits involved are those of your own plan. At announcement, the beta was rolling out to some Pro, Max, and Ultra accounts.